**I set `--git-host-rewrite` on our Claude Code self-hosted runner, then added `--use-anthropic-git-proxy`. The rewrite should still apply, right?**

Not to any repository the proxy serves. Both URL rewrite flags on the self-hosted runner, `--git-host-rewrite` and `--git-ssh-rewrite`, do nothing for a repository handled by the Anthropic git proxy. With `--use-anthropic-git-proxy`, the runner asks Anthropic to serve git, and for a session Anthropic serves, the clone, fetches and pushes travel through Anthropic with the session's short-lived token. Leaving the rewrite flags on the command line doesn't redirect those repositories. This applies to self-hosted environments, which run Claude Code cloud sessions on runners in your network and are in public beta on Team and Enterprise plans.